**Step 2 of `tres-request-skill-update`: Understand the Feedback**

Step 2 of `tres-request-skill-update`, the feedback skill in the TRES Finance plugin for Claude Code, is called Understand the Feedback. It tells Claude to let the user describe the feedback in their own words first and only then to classify it. Claude is to confirm the choice with "It sounds like this is a {category} — is that right?" It should also identify the specific skill or MCP tool concerned, or note that the feedback is general or about the plugin overall.